The `pyvar-credit-risk` skill, part of the Pyvar Credit Risk plugin in the Claude plugin marketplace, gives access to functions that include expected loss, PD/LGD/EAD (probability of default, loss given default, exposure at default), and credit VaR (value at risk) by both the Vasicek and Monte Carlo methods. It also covers IRB (internal ratings-based) and standardised capital, SA-CCR (the standardised approach for counterparty credit risk), XVA in the forms CVA, DVA and FVA (credit, debit and funding valuation adjustments), and CDS (credit default swap) pricing.